The head of litigation at an energy services company is juggling many matters and worries that a newly served subpoena hides more than one date she could miss.

The subpoena-triage skill in the litigation-legal plugin, from Anthropic's claude-for-legal repository, identifies four deadlines and makes calendaring all of them an immediate action item. The response deadline follows the forum's researched rule; if more time is needed, a meet-and-confer to extend it is standard. The objection deadline follows the federal or state rule plus any local variant. The production date governs if no objections succeed. The motion-to-quash window applies if the company pursues that path, and its timing is critical.

The skill counts a missed deadline and a missed motion-to-quash window among its failure modes. Running `/subpoena-triage` has Claude produce the deadline calendar for her review.